**Q: Isn't the object from `client.messages.stream()` a subclass of `Stream`? My `isinstance(obj, Stream)` check returns `False` on v1 of the Anthropic Python SDK.**

It has not been a subclass for many releases. `client.messages.stream()` yields a `MessageStream` (`AsyncMessageStream` in async code). After those classes stopped inheriting from `Stream` and `AsyncStream`, a compatibility shim kept `isinstance()` checks passing with a `DeprecationWarning`. Version 1 removed the shim, so the check now returns `False`. Test for the concrete class:

```python
from anthropic.lib.streaming import MessageStream

if isinstance(obj, MessageStream):
    ...
```

Keep `Stream` only when you really mean a raw stream from `create(stream=True)`.